**`InputGuardrailTripwireTriggered` and its Claude Agent SDK counterpart**

`InputGuardrailTripwireTriggered` is the exception that the OpenAI Agents SDK (`openai-agents` 0.9.3) raises when an input guardrail blocks a message. It is imported from `agents.exceptions`, and the caller has to catch it. A Python port to the Claude Agent SDK that uses a plain-function input check raises nothing: the check supplies its own rejection text, such as a request to include a dollar amount, and the agent is never run.

```python
from agents.exceptions import InputGuardrailTripwireTriggered

# OpenAI Agents SDK side; agent is the guarded Agent, msg is the user message
try:
    result = await Runner.run(agent, msg)
    out = result.final_output
except InputGuardrailTripwireTriggered:
    out = "[guardrail: InputGuardrailTripwireTriggered]"
```